Following an example project's setup instructions exactly, a computer science student named Lucía points her test traffic at the port shown in a command, and one part of the app receives nothing. The Rivet SDK skill in the partner-built Zoom plugin for Claude warns about this trap in the Zoom Rivet samples. Some sample README commands imply one port, while the module receivers, the servers that `client.start()` bootstraps, may actually use `base+1` or per-module ports. Here `base+1` means the port one above the base port.

The warning is consistent with a pattern the skill confirmed: multi-module Rivet samples use a unique port for each module. Lucía should find the port that the silent module's receiver really uses, considering `base+1` and a module-specific value, and send webhook callbacks there with the required `/zoom/events` suffix.